**Can my Claude Code hook tell whether a model change came from a person typing or from our Agent SDK app?**

Yes, read the `source` field in the input of the PreModelSwitch hook, which Claude Code v2.1.251 and later runs before applying a requested model switch. It takes one of three values:

- `"command"` covers requests such as `/model <name>`, changing the Model setting in `/config`, or turning on fast mode.
- `"picker"` means the choice was made in a model picker.
- `"sdk"` marks a `set_model` request, or a model change inside an `apply_flag_settings` request, sent by an Agent SDK host or by Remote Control.

Because Agent SDK hosts and Remote Control share the `"sdk"` value, this field alone won't separate your app from a Remote Control client.